Sessions in Claude Managed Agents, which is in beta on Claude Platform, are stateful resources. That description includes outcome-oriented sessions, meaning sessions given a `user.define_outcome` event so that the agent iterates toward a target. A session's transcript persists until the developer deletes it. This fact accompanies the zero data retention (ZDR) status of outcomes, which is not eligible except for self-hosted Managed Agents under Legacy ZDR.